`tiktoken` does not miss Claude's token count by a fixed margin. OpenAI's tokenizer undercounts Claude tokens by roughly 15-20% on typical text, but on code or non-English input the undercount is much larger. A developer who feeds it a source file or a document written in Japanese therefore cannot assume that the 15-20% range applies. Such input, like any other, should be counted with the Claude API's `count_tokens` endpoint and the model ID intended for inference.